Claude 4.7 and later models, along with Claude Mythos Preview, run on a newer tokenizer than Claude Sonnet 4.6 and earlier models, which keep the previous one. A tokenizer determines how many tokens a piece of text becomes. The newer one contributes to improved performance on a wide range of tasks, and it yields approximately 30% more tokens for the same text. That percentage is an approximation, because the exact increase depends on the content and the shape of the workload.